**Handing source material to an agent**

A developer building a grant-writing assistant on Managed Agents needs the agent to work from past proposals and a photo of a planning whiteboard. So far she has pasted long passages of text into messages by hand.

Files uploaded through the Files API each get a `file_id`, and Managed Agents can use them in two ways.

The first is mounting. Uploaded files are attached to the session's sandbox as session resources, which appear under `/mnt/session/uploads` and are read-only. She mounts the past proposals so the agent can read them there without changing them.

The second is a direct reference. A `user.message` event can include an `image` or `document` block that points to a `file_id`. She sends the whiteboard photo this way, in an `image` block.